**I wrote my AI disclosure for a long report. Do I need a different one for the slide deck that goes to leadership?**

Different audiences need different levels of detail, so adapt it. An AI diligence statement acknowledges AI's role in your work and commits you to responsibility for the final output. When you draft one with an AI tool, you can ask for several versions in one request. For example:

> Can you create two versions of this AI diligence statement? One for the full internal report (2-3 paragraphs with specific details about the review process) and one shorter version for the executive summary slide deck (2-3 sentences that capture the essentials).

The report version has room for your review process, while the slide version keeps only the essentials.